Computing every proof on the client side is possible with Anthropic's beta Access Transparency log, because hashes and entries are offered as static tiles that can be cached, alongside signed checkpoints committing to the log's contents. This layout is defined by the open C2SP tlog-tiles specification (https://c2sp.org/tlog-tiles), so tools written for it understand the log's checkpoints, tiles and proofs. Developers who know the Go module checksum database or Certificate Transparency have met the same append-only, tamper-evident technique.